The owner of a four-person architecture studio wants her staff to work together in the same project, and she assumes the highest personal tier will allow it. It won't. On Claude's pricing page, project sharing and collaboration is marked No on all four individual plans: Free, Pro, Max and Ultra. It is marked Yes on Team, Enterprise (self-serve) and Enterprise (sales-assisted).

Three other features follow the same split. Claude Motion, Claude Tag and Enterprise search are included on Team and both Enterprise plans and on none of the individual plans. Despite its name, Enterprise search comes with Team too. Moving from Pro up to Max or Ultra leaves all four features unavailable, so the studio needs an organization plan, and Team already includes each of them.